Lena, a platform engineer at a logistics company, turned on per-person session names for one of her three AWS upstreams. Part of the Claude traffic now shows by developer in AWS, while the rest is still lumped together.

In the Claude apps gateway, per-developer AWS cost attribution is set upstream by upstream, an upstream being a destination for inference in `gateway.yaml`. Lena should put `assume_role` with `session_name` on every `bedrock` and `mantle` upstream:

```yaml
    assume_role:
      role_arn: arn:aws:iam::123456789012:role/claude-gateway-bedrock-user
      session_name: email
```

One exception remains. An upstream that authenticates with `aws_bearer_token` can't take `assume_role`, and the gateway refuses to start when the two are set together. Requests through such an upstream stay under one principal. The block needs Claude Code v2.1.281 or later on a `bedrock` upstream and v2.1.318 or later on a `mantle` upstream.